To trigger the "This meeting is being recorded" notification for compliance, a developer recording a Zoom meeting in a browser must still call the recording API. The capture itself has to come from a third-party browser recording solution, because the Web platform lacks native Zoom SDK support for raw recording of unprocessed audio and video. Both requirements are set out in the Raw Recording guide of the partner-built Zoom plugin in Anthropic's knowledge-work-plugins repository.